**Q: I've piled up a lot of skills in Claude Code, some my own and some from plugins, and I suspect half of them never fire. Is there a way to see which ones are dead weight?**

Run `/skill-doctor` at the Claude Code prompt. It reports what each of your skills costs and how often each gets used, and it flags the skills that appear in Claude's skill listing but have never been invoked. Skills that come from plugins are included in that check, so it covers both halves of your collection.

```text
/skill-doctor
```

In an interactive session, the report opens inside the `/plugin` manager, on its **Stats** tab.